Get Tunnel Certificate, from the research-preview Claude Tunnels API, can be called with curl. The command puts the tunnel ID and certificate ID in the URL and sends three headers: the API version, the required beta value, and the API key as a bearer token.

```bash
curl https://api.anthropic.com/v1/tunnels/$TUNNEL_ID/certificates/$CERTIFICATE_ID \
    -H 'anthropic-version: 2026-10-21' \
    -H 'anthropic-beta: mcp-tunnels-2026-06-22' \
    -H "Authorization: Bearer $ANTHROPIC_API_KEY"
```

It retrieves one CA certificate attached to the tunnel. The Tunnels API may change without a deprecation period.